A developer of an event-ticketing service set up a Claude Code cloud scheduled task that starts on GitHub events. He is now traveling for a month on networks that his Claude Enterprise organization doesn't permit. His teammates notice that new runs keep starting, and he can't open the task to change it.

This is a known limit of the Claude Enterprise IP allowlist, the beta feature that confines covered apps to specific IP ranges. A blocked user's cloud scheduled tasks go on starting runs, on schedule or on GitHub events, and no time limit ends them. The limit applies to scheduled tasks in Cowork, to those in the unified Claude experience, and to Claude Code cloud scheduled tasks. From outside the list, the user can't open or change these tasks in the Claude apps, so editing his requires connecting through a listed network.